The Job Post Structure Guide in the job-post-builder skill of Anthropic's Small Business plugin says a job post's tone should match the company's voice. It illustrates the point by noting that a startup sounds different from a regulated enterprise. The guide gives Claude two ways to settle the tone: ask the user if unsure, or infer it from any existing materials Claude has found.